**Delegating to Agents plugin: adapted from someone else's work, right? Whose?**

Right, it is an adaptation. The Claude marketplace listing for Delegating to Agents credits Lex from SigmaStudioz with adapting it, and it names `davidondrej/skills` as the work that the plugin was adapted from. The listing puts "(MIT)", the name of a software license, directly after `davidondrej/skills`. In full, the credit line reads: "Adapted by Lex from SigmaStudioz from davidondrej/skills (MIT)." The plugin itself hands bounded work to another AI agent's command-line or text-based interface, and the listing names Codex, Cursor, Pi, Claude Code and Hermes as those agents.